A model switch happens when a router or a fallback moves an ongoing Messages API conversation from one model to another. The code that does this should keep sending the conversation's whole history after the move. For the switch from Claude Haiku 4.5 to Claude Haiku 5.5, the conversation's reasoning is kept. That statement covers this one direction: Claude Haiku 4.5 can't read thinking blocks from Claude Haiku 5.5, so the reverse move doesn't carry those blocks over.